An operations director at a furniture retailer has been asked by her board to explain how other companies are changing the way they work now that AI tools are common. She wants published research and analysis she can cite, not product manuals.

The Insights area of claude.com, at claude.com/resources/insights, fits that need. It collects "research, trends, and analysis on how AI is reshaping the way organizations work, plan, and build." Each entry shows a date, a title and a short summary, and many carry a product tag such as Claude Platform or Claude Cowork.

For her board paper, she could open "Building commerce agents with Claude" (Sep 2, 2026). Its summary says that retailers running shopping agents on Claude have seen carts up to 35% larger and shoppers 60% more likely to complete a purchase.